Luis maintains his team's Claude Code settings on Windows machines. After an update, a rule that had sat in the file for months was suddenly flagged as an error: `Bash(ls) x`.

The rule had never worked. Permission rules with text after the closing parenthesis never matched anything, and Claude Code used to ignore them silently. Version 2.1.260 (September 3, 2026) changed this so that they are reported as invalid settings. Luis should rewrite the rule so that nothing follows the closing parenthesis, or delete it.

The same release helps with a second trap in his file, a path rule such as:

```
Edit(C:\dir\(name)\**)
```

Here `\(` is read as an escaped parenthesis and not as a path separator followed by a parenthesis. Claude Code 2.1.260 improved the settings error for such rules so that it suggests an unambiguous spelling, which Luis can adopt.